A teacher using a worksheet generator interrupted a large batch to double-check the syllabus, found it fine, and waited for worksheets to start appearing again. None came. The app had sent `user.interrupt` to its Claude Managed Agents (beta) session and had no step for picking the work back up.

The batch is a workflow run, a dynamic workflow that the agent started for work with many pieces. The interrupt didn't end it, but after an interrupt the session's runs might wait for the client to speak. The app needs a Resume action that sends a `user.message` asking the agent to carry on:

```text
Continue your workflow runs.
```

If the session is `idle` with `budget_reached`, raise or remove the budget first, because the message returns 400 until then.